About 2–3 minutes is how long Anthropic says nonprofit verification takes through its partner Goodstack. This route is for organizations of up to 150 seats buying the Team plan of Claude for Nonprofits. After approval, an email arrives for completing setup, and the discount is already in place. Organizations on the Enterprise plan follow a different path: Anthropic's nonprofit sales team verifies them itself as part of the sales process.